After switching Claude Code to its flicker-free view in iTerm2, a game developer finds the mouse wheel dead. The Page Up and Page Down keys scroll fine, yet clicking a collapsed tool result does nothing and dragging selects no text.

The view is fullscreen rendering, a research preview, and its mouse wheel scrolling depends on the terminal forwarding mouse events to Claude Code. Most terminals forward them whenever an application asks. iTerm2 treats this as a per-profile setting, and a silent wheel alongside working `PgUp` and `PgDn` keys is the telltale symptom.

To fix it, he opens Settings → Profiles → Terminal in iTerm2 and turns on Enable mouse reporting. The same option is required for click-to-expand and text selection, so it covers all three complaints. Because the setting belongs to a profile, he changes it on the one he runs Claude Code in.